**Briefing: explaining Claude Managed Agents to a skeptical founder**

*Context.* The launch-your-agent skill for Claude Code interviews technical founders about agents they want to build on Claude Managed Agents (CMA). Its example bank, collected on 2026-06-14, supplies material for explaining the product and showing that it runs in production.

*The architecture in one breath.* The bank recommends an Anthropic engineering post titled "Scaling Managed Agents: decoupling the brain from the hands". In the bank's summary, the post divides the system into three parts. The brain is the model together with its harness. The hands are the sandbox. The session is the persistent event log.

*The production evidence.* When a founder asks "is anyone actually doing this?", the bank directs them to customer stories in two posts on the Claude blog: "Claude Managed Agents: get to production 10x faster" and "the evolution of agentic surfaces". It draws two points from them, which it also treats as the pitch to founders. The agent operates inside systems a company already has, namely its codebase, wiki, ticketing and chat. The managed harness, the bank says, removes the infrastructure build entirely.

*A cookbook for the chat case.* Among Anthropic's applied cookbooks, slack_data_bot places an agent inside a chat tool. It wraps a data analyst agent in a Slack bot: someone @mentions the bot with a CSV, and replies continue the same session. The cookbook demonstrates sessions as conversations, resuming sessions, and using one's own app as the interface.